**Preparing a large change and tuning the model in Claude Code**

If a big change is coming up in a Claude Code task and you want a written plan first, the command to run is `/plan`. When the need is a different model partway through the session, switch with `/model`. And when the model is right but you want it to apply more or less reasoning, the setting to adjust is reached through `/effort`. All three are typed at the start of a message inside the session.